A team runs a market-research tool whose helper agents read many supplier web pages. They assume that, since only their own messages express what they want, text on those pages cannot sway whether a tool call goes through.

That assumption is wrong for Claude Managed Agents (beta) multiagent sessions, where a coordinator agent delegates work to subagents in separate threads. Under the `auto` tool permission policy, the client's intent is limited to `user.message` text and the `user.define_outcome` description sent on the primary thread. The server is still able to read other text in the session, though, and such text can affect a permission decision, including pushing it toward allowing the call.

For a tool where the team wants the decision to be theirs, the `always_ask` policy pauses the call for approval, and the client answers with `user.tool_confirmation`.